**Q: Claude for Legal, corporate-legal plugin: how do I set it up, and is there a way to kick off a deal?**

One command serves both purposes. `/corporate-legal:cold-start-interview` runs the house cold-start, and it takes an optional `--new-deal` flag for a deal kickoff.

```
/corporate-legal:cold-start-interview
/corporate-legal:cold-start-interview --new-deal
```

In Anthropic's Claude for Legal repository, a cold-start interview is the first thing to run in any plugin. It asks how your practice works, reads your seed documents and writes a practice profile that every other skill reads from. The flag is not required for the corporate-legal house setup; add it when you want the deal kickoff.